Admin API, Usage and Cost Analytics API, Compliance API: these three interfaces make up the administration and governance side of Claude Platform. Their purpose differs from that of platform features such as batch processing, prompt caching or custom tools, which concern requests to Claude. A developer whose task is to administer or govern an organization's use of the platform works with this group of three APIs.